**Q: My deck's headline is "power users generate more revenue." A reviewer called it circular. What do they mean, and how should I build the segments instead?**

The reviewer is describing what the `/validate-data` skill, from the data plugin in Anthropic's knowledge-work-plugins repository, calls selection bias in segmentation. It occurs when segments are defined by the outcome being measured, which creates circular logic. The skill uses "Power users generate more revenue" as an example, noting that they became power users by generating revenue. Its second example is "Users who completed onboarding have higher retention," where the users self-selected. The prevention it gives is to define segments based on pre-treatment characteristics, not outcomes.